In code review at a hiking-trail guide app, a teammate flags a reporting script written from memory. It passes `workspace_id="wrkspc_..."` as a single string, groups by `"workspace_ids"`, and reads `row.total_tokens`. The aim is token counts per Claude Platform workspace from the Usage and Cost Analytics API in the Python SDK, and each of those names is off.

The filter is plural, `workspace_ids`, and takes a list of `wrkspc_` IDs. The `group_by` argument also takes a list, holding the singular `"workspace_id"`. Returned rows are nested, with the workspace ID under `row.group` and the token count under `row.usage`.

```python
import anthropic

client = anthropic.Anthropic()

rows = client.beta.organization.analytics.usage.list(
    starting_at="2026-09-01T00:00:00Z",
    ending_at="2026-09-08T00:00:00Z",
    time_bucket_width="1d",
    workspace_ids=["wrkspc_01JwQvzr7rXLA5AGx3HKfFUJ"],
    group_by=["workspace_id"],
)

for row in rows:
    print(row.group.workspace_id, row.usage.total_tokens)
```